An app that authorizes a person, pushes an authorization request, or requests tokens while signing in with Claude is talking to `auth.claude.com`. The issuer value of this beta feature points at a different host: it is `https://identity.anthropic.com/users`. Should a needed endpoint be missing from the discovery document, the general Claude Platform OAuth endpoint URLs fill the gap. The host that serves the discovery document and the key set, matching the issuer, is `identity.anthropic.com`.